A solo developer is writing a connector that forwards Claude admin events to a chat channel. He assumes he must arrange an enterprise contract before he can see a single real record, so he has been testing against handmade JSON.

His connector needs only the Compliance API's Activity Feed, the log of who did what and when, and testing that feed doesn't require a Claude Enterprise organization. An eligible standalone Claude Console organization works as a test bed.

As an organization admin, he enables the Compliance API on the test organization, then creates a new Admin API key in Claude Console and queries the feed with it. The order matters: the key carries the `read:compliance_activities` scope only when created while the Compliance API is enabled. Recording isn't retroactive, so he should perform a few administrative actions after enabling it to have events to read.